`ant apply` is the `ant` CLI command that syncs agents, environments and skills for Claude Managed Agents (beta) from version-controlled files. It works with `claude-lock.json`, where an agent's ID is recorded. To change an agent managed this way, edit its file and re-run the command, since an update made outside the files makes the next `ant apply` refuse to run. The CLI can also drive the API from the shell, where it offers `--transform` and `@file` inlining.